**`null` versus omission in `settings`**

A `settings` object in the Claude Tag API (beta, Claude Enterprise only) treats a missing key and a `null` key differently. Leaving a setting out keeps it unchanged. Sending `null` clears it, and the channel or workspace inherits it again. This body clears the model and leaves the other five settings alone:

```json
{"settings": {"model": null}}
```

Two exceptions apply: the reply mode and a restricted pool each have their own rules for clearing.